Checking `stop_reason`, running a tool and sending its result back in another request is the work of an agent loop. On Claude Platform, that loop isn't required when the tool is web search, code execution or web fetch. Anthropic runs those on its side, so the response to the `messages.create` call already holds the tool's result alongside Claude's text. This is the defining behavior of server tools. It doesn't extend to client tools such as memory and bash, which the developer's own code still has to run.